**Q: Streaming in Python. How do I know a content block is done, versus the whole message?**

Watch for two different events on the `MessageStream` that `client.messages.stream()` yields in the Anthropic Python SDK. The `content_block_stop` event fires when a full ContentBlock object has been accumulated, and the block is available as `event.content_block`. The `message_stop` event fires when a full Message object has been accumulated, and the message is available as `event.message`. In both cases the SDK has already assembled the object, so you read it from the event.

```python
async for event in stream:
    if event.type == "content_block_stop":
        print("block finished:", event.content_block)
    elif event.type == "message_stop":
        print("message finished:", event.message)
```